A quick terminal check of a skill

Noor, a freelance developer, has an Anthropic API key and a skill ID from a client. Before writing any application code, she wants to confirm from her shell that the ID resolves to something.

A single curl command against the Claude API's beta Get Skill endpoint does this. She exports `SKILL_ID` and `ANTHROPIC_API_KEY`, then runs:

```bash
curl https://api.anthropic.com/v1/skills/$SKILL_ID \
    -H 'anthropic-version: 2026-10-21' \
    -H "Authorization: Bearer $ANTHROPIC_API_KEY"
```

The host is `api.anthropic.com`, and the skill's ID ends the path. One header sets `anthropic-version` to `2026-10-21`, and the other sends her API key as a bearer token in `Authorization`. A 200 response contains a `BetaSkill` object, whose example includes fields such as `display_name` and `latest_version_id`.